**Imports and types checklist for Managed Agents vault code in Java**

Unresolved symbols in vault code can come from looking in the wrong package. A vault in Claude Managed Agents stores credentials for MCP (Model Context Protocol) servers, and the Java SDK splits its classes between two beta packages. `VaultCreateParams` sits in `com.anthropic.models.beta.vaults`. The credential parameter classes sit one level down, in `com.anthropic.models.beta.vaults.credentials`: `CredentialCreateParams`, `CredentialUpdateParams` and the `BetaManagedAgentsMcpOAuth*` parameter classes.

```java
import com.anthropic.core.JsonValue;
import com.anthropic.models.beta.vaults.VaultCreateParams;
import com.anthropic.models.beta.vaults.credentials.BetaManagedAgentsMcpOAuthRefreshUpdateParams;
import com.anthropic.models.beta.vaults.credentials.BetaManagedAgentsMcpOAuthUpdateParams;
import com.anthropic.models.beta.vaults.credentials.CredentialUpdateParams;
import java.time.OffsetDateTime;
```

Two of these imports come from outside the vault packages, and each serves one field.

1. `JsonValue` is in `com.anthropic.core`. It wraps the values of vault metadata, such as an external user ID:

```java
var params = VaultCreateParams.builder()
    .displayName("Alice")
    .metadata(VaultCreateParams.Metadata.builder()
        .putAdditionalProperty("external_user_id", JsonValue.from("usr_abc123"))
        .build())
    .build();
```

2. `OffsetDateTime` is the standard `java.time` class. It is the type of an OAuth credential's `expiresAt`, as in `.expiresAt(OffsetDateTime.parse("2026-04-15T00:00:00Z"))`.

One more check applies to code that changes an existing credential: look for `Update` in the class names. The new `accessToken`, `expiresAt` and `refresh` are set on `BetaManagedAgentsMcpOAuthUpdateParams`, and the new `refreshToken` is set on the nested `BetaManagedAgentsMcpOAuthRefreshUpdateParams`. These are different classes from the ones used at creation, `BetaManagedAgentsMcpOAuthCreateParams` and `BetaManagedAgentsMcpOAuthRefreshParams`, so a rotation method adapted from creation code needs its own imports.